Owen, a mobile developer on a Mac, has shared several screenshots while debugging a layout problem. The reply says that the misaligned button appears in `[Image #1]`, and he can't remember which screenshot that was. He starts hunting through his screenshots folder to work it out.

He doesn't need to search. When Claude references an image in Claude Code, as in `[Image #1]`, that reference is a link. On a Mac, Owen uses `Cmd+Click` on the link, and the image opens in his default viewer. His colleague who works on Linux would use `Ctrl+Click` instead, and `Ctrl+Click` is also the combination on Windows.